**Anthropic Java SDK 1.1.0**

Anthropic Java SDK 1.1.0 came out on 2025-04-03. On the API side, it extracted ContentBlockDelta events into their own schemas. The client received four changes: an enum validation method, an exposed setter and getter for the request body, more lenient datetime deserialization, and more robust union deserialization.